Getting exactly Rails 7.1.0 into an agent's cloud sandbox means writing `"rails:7.1.0"` under `gem`, whereas SQLAlchemy 2.0.30 is written `"sqlalchemy==2.0.30"` under `pip`. Express 4.18.0 becomes `"express@4.18.0"` under `npm`, and hyperfine 1.18.0 becomes `"hyperfine@1.18.0"` under `cargo`. Go modules use a path, for instance `"golang.org/x/tools/cmd/goimports@latest"` under `go`, while a system package fetched through apt-get, like `"graphviz"`, goes under `apt`. In Claude Managed Agents (beta), these lists all live in the environment's `packages` field.